When two systems report the same fund, an advisor still sees a single row for it. If their figures carry different as-of dates, each figure is listed with its source and date. If they agree at the same date, the number appears once and all sources are credited, unless one rounds a net asset value (NAV) that the other gives in full, in which case each version appears. This is how the position table of the alts-brief skill, in Anthropic's Claude for Financial Advisors plugin, handles overlapping reports.